**Timeline: the fictional flaky-test incident INC-2007 in oncall-kit**

The anthropics/oncall-kit repository on GitHub, a reference implementation for putting Claude in a team's incident channel, includes a sample incident thread at `test-fixtures/corpus/threads/INC-2007.md`. Its heading marks it "FICTIONAL — test fixture", so neither the incident nor the on-call engineer in it, Priya Shah, is real. The thread is dated 2026-06-06 and runs in this order:

1. **Alert, 08:10.** An account named alerts-bot posts that `ci-flaky-test` is firing and points readers to #ci-alerts. The engineer replies that she is on it.
2. **Scoping.** She compares the failure rate by pipeline over 6 hours with the previous day, using this query:

```
sum(ci.test.failures) by (pipeline)
```

3. **Timeline check.** She looks at the releases feed and at merges to `ci/` paths in the last 2 hours.
4. **Log reading.** One full failure log comes out of the log store, and she notes that she is "reading it honestly, not just the summary."
5. **Root cause.** Her diagnosis is a "flake cluster on one runner class."
6. **Fix.** The remedy is recorded as "skip + capacity note."
7. **Resolution, +19m.** Metrics have returned to baseline, and she resolves the incident.

Only two entries carry a time of their own: the alert at 08:10 and the closing message at +19m. The sequence moves from measuring the failures, to checking recent changes, to reading detailed evidence, and the thread closes only after the metrics confirm recovery. The oncall-kit repository is not maintained and does not accept contributions.